A graduate student turns an AI coding tool's thinking setting all the way up and wonders whether the model will now think that hard on every small request, and whether anything lies beyond the top setting.

Boris Cherny, creator of Claude Code at Anthropic, offered his mental model in the Ramp episode of Office Hours with Boris Cherny, during a discussion of Fable. Test time compute, he said, goes from low to medium, to high, to extra high, to max. Each setting is a ceiling: "This is the maximum amount of thinking the model can use." The model won't always use it.

Beyond max, Cherny views dynamic workflows, in which Claude orchestrates a bunch of subagents, as "just the next level." He described them as another, new form of test time compute.